For some organizations, per-user Claude Code reporting comes from an LLM gateway or OpenTelemetry, the spending cap is set with the cloud's own budget controls, and spend is read in the cloud billing console. This arrangement applies when Claude Code is accessed through a cloud provider: Amazon Bedrock, Google Cloud's Agent Platform, or Microsoft Foundry.